**Recipe: extracting a list of action items in Python without losing entries**

JSON outputs on the Claude API constrain the response to a schema passed in `output_config`. A list whose items end in long free text has a known weakness on supported models such as `claude-opus-5-6`: the array can stop after its first item. This recipe makes the free-text `note` required and lists a short required property, `owner`, after it.

```python
import anthropic

client = anthropic.Anthropic()

item = {
    "type": "object",
    "properties": {
        "note": {"type": "string"},
        "owner": {"type": "string"},
    },
    "required": ["note", "owner"],
    "additionalProperties": False,
}

response = client.messages.create(
    model="claude-opus-5-6",
    max_tokens=4000,
    messages=[
        {
            "role": "user",
            "content": "List the action items: Ana drafts the budget. Raj books the venue.",
        }
    ],
    output_config={
        "format": {
            "type": "json_schema",
            "schema": {
                "type": "object",
                "properties": {"actions": {"type": "array", "items": item}},
                "required": ["actions"],
                "additionalProperties": False,
            },
        }
    },
)
```

This version assumes that every action has both a note and an owner. If the input might lack either one, leave the property in `required` and also allow `null` for it. Without `null`, Claude might make up an owner for an unassigned task. Dropping the property from `required` is no better, because Claude might skip an optional property even when the text supplies a value.

The value of `max_tokens` should be about twice the expected output, with thinking included in the estimate. Here, 4000 suits a call expected to produce around 2000 tokens of thinking and JSON combined. The margin is needed because thinking tokens count toward the limit, thinking is enabled by default for many models, and output that the response doesn't return can use up the limit too.